**`s3_not_found_error`**

`s3_not_found_error` identifies `BetaManagedAgentsS3NotFoundErrorObject`, which appears in the `error` field of a `session.error` event in beta Managed Agents sessions on Amazon Bedrock. It means that something the sandbox needs from S3 is missing: either the bucket of a mount or the object of a copy does not exist. No tool runs in the sandbox until the sandbox starts successfully. The object also carries `message`, `path` and `retry_status`.